The `tool-results` directory of a Claude Code session, located under `~/.claude/projects/`, receives MCP tool results that are too big for the conversation. When a successful result with no image content goes over the token limit (25,000 by default, set with `MAX_MCP_OUTPUT_TOKENS`), Claude Code writes it to a file there. The conversation then holds a message naming the file path, and Claude reads the file when it needs the content.